A recruiter-facing search tool shows an activity feed, and its developer wants to label which candidate lookups came from Claude itself and which came from a script that Claude wrote. So far she has been guessing from the order of blocks in the response.

The Claude API already reports this. Every `tool_use` block includes a `caller` field that indicates how the tool was called. A direct call, meaning traditional tool use, carries:

```json
{ "caller": { "type": "direct" } }
```

A call made through programmatic tool calling, in which Claude's code runs in a code execution container (tool version `code_execution_20260120` or later) and invokes the tool as a function, carries:

```json
{
  "caller": {
    "type": "code_execution_20260120",
    "tool_id": "srvtoolu_abc123"
  }
}
```

Her feed reads `caller.type` on each block and chooses the label from that value, with no guessing from position.